**Blue first: storing converted Zoom video pixels on Windows**

Blue comes first, green second and red third when a converted Zoom Video SDK pixel is stored, because BGR is the Windows format. Each pixel takes three bytes, starting at `yIndex * 3`, where `yIndex` equals `y * width + x`. Before storage, any channel below 0 becomes 0 and any above 255 becomes 255.

```cpp
// Store as BGR (Windows format)
rgbBuffer[yIndex * 3 + 0] = (unsigned char)B;
rgbBuffer[yIndex * 3 + 1] = (unsigned char)G;
rgbBuffer[yIndex * 3 + 2] = (unsigned char)R;
```

The code closes the inner loop of `ConvertYUV420ToRGB` in the partner-built Zoom plugin, part of Anthropic's knowledge-work-plugins GitHub repository.